A cascade, in a Claude Enterprise deployment, is the chain of downstream changes set off when one setting changes. Adding a group is a clear case. Before anyone in the new group goes live, it needs four things: a surface grant (which products, such as Claude chat, Claude Cowork or Claude Code, the group can use), a connector scope, a spend cap and a dashboard filter. One change under Structure & Identity therefore reaches the Access, Spend and Visibility decisions.